Keep, replace or remove: a Claude Managed Agents (beta) session can do one of these to each overridable setting of its agent. Keeping means leaving the field out, so the referenced agent version supplies it. Replacing means sending a value, which takes over in full. Removing means sending `null`, or an empty array for a list field. Removal always works for `system` and `skills`, never for `model`, and only conditionally for `tools` (the effective `skills` must be empty) and `mcp_servers` (no `mcp_toolset` may still reference the agent's servers). These rules govern the `agent_with_overrides` object.